Sorting model names for a bike-repair shop's booking assistant, an apprentice developer files `claude-haiku-4-5` and `claude-sonnet-4-6` under a single heading: short names that stand for something longer. Both lack a date, so the grouping seems natural.

On the Claude API only the first belongs under that heading. `claude-haiku-4-5` is a convenience alias, a shorter name that the Claude 4.5 models have. It points to the most recent dated snapshot of its minor version, and a dated snapshot has an ID like `claude-haiku-4-5-20251001`.

`claude-sonnet-4-6` has the same shape but stands for nothing longer. In the Claude 4.6 generation and later, the dateless ID is the snapshot itself. The guarantee that the underlying model stays constant covers model IDs such as `claude-sonnet-4-6`, and it does not cover aliases such as `claude-haiku-4-5`.